A medical writer at a small drug company is drafting the safety part of a phase 2 protocol. Her manager asks whether finishing the reporting sections will cover everything the company owes regulators when participants are harmed.

It will not. She is using `FDA-Clinical-Protocol-Template.md`, the NIH/FDA clinical protocol template included in the clinical-trial-protocol skill in Anthropic's anthropics/healthcare GitHub repository. Section 8.3.5 (Adverse Event Reporting) and Section 8.3.6 (Serious Adverse Event Reporting) address the responsibilities of investigators for reporting these events. Both open with the same caution: sponsors have additional responsibilities under regulations that the template does not describe. Those responsibilities should be incorporated into relevant standard operating procedures (SOPs). She therefore completes 8.3.5 and 8.3.6 for the investigators' duties and tells her manager that the company's further obligations as sponsor belong in its SOPs.